A user who has a design document (a PDD or SDD), or only a request written in ordinary language, and wants it turned into an Automation Anywhere solution can find a plugin for that in the Claude marketplace. The listed scope runs from building through running, testing and maintenance, all carried out in the user's own Control Room by way of its API. That plugin is named Automation Anywhere Code.